**Pairing session: a new engineer meets thinking blocks**

Priya had joined a team whose Python service sends failing test output to Claude Opus 5.6 (`claude-opus-5-6`) over the Messages API. She pointed at a loop that Tomás had written after the `client.messages.create` call:

```python
for block in response.content:
    if block.type == "text":
        print(block.text)
```

"Why loop at all?" she asked. "Couldn't we print the first item in `response.content`?"

Tomás explained that the service uses thinking. Claude works the problem out before it replies, much as a person would on scratch paper, and that work is kept separate from the answer. The first block in the response therefore isn't always the answer, and the safe approach is to look at each block's type and print the `text` ones.

Priya asked who decides how much working-out happens. Claude does, Tomás said, request by request. He added that their service is the kind that profits most, because tasks with several steps, such as debugging, analysis and agent work, gain more from thinking than others.

"When would we touch the settings?"

He listed four triggers. The first is wanting to see how Claude got to an answer. The second is shallow replies to hard questions. The third is a bill for more reasoning than routine requests need. The fourth is a long agent task during which users can't tell what is happening. None of the four applied to the service that week, so they left the request unchanged and moved on to the next file.